**Why can an MCP tunnel hold two certificates? And why is the one I revoked still sitting in the list?**

The second slot is there for rotation with no downtime. An MCP tunnel on Claude Platform (research preview) allows up to two active CA certificates, so old and new can overlap. Register the new certificate alongside the old one, redeploy your proxy with the new key pair, and confirm that traffic is flowing. Only then click **Revoke** on the old certificate's row in the **Certificates** section of the tunnel's detail page in the Claude Console. The leftover row is expected: revoked certificates stay visible in the list, marked with a **Revoked** badge.